Every month, the developer of a lead-reply tool for car dealerships tallies each dealer's Claude usage in a spreadsheet, decides what to charge for it and sends invoices by hand. She would rather have each dealer pay for its own usage.

Linked billing, available in beta on the Claude API, lets a customer link its Claude organization to a developer's app. The linked organization then pays for the app's usage at the organization's own rates, so a dealer's cost follows the dealer's rates rather than a figure from her spreadsheet.

The dealer learns this during approval on `auth.claude.com`. The approval page's **How it works** screen states that the organization pays for this usage at its own rates, and the person approving clicks **Continue** to move on.